How much capacity backs a self-hosted Claude Managed Agents sandbox, how it is pooled and how it is networked are decisions you carry out on your own infrastructure. The environment definition has nowhere to record them, since it offers no pool, capacity or networking sub-fields. Creating the environment therefore takes a config with only the type in it, as in this Python SDK call:

```python
client = anthropic.Anthropic()

environment = client.beta.environments.create(
    name="self-hosted", config={"type": "self_hosted"}
)
```

`{"type": "self_hosted"}` is the whole configuration.